SharedArrayBuffer / cross-origin isolation is one of the general performance levers named in "Web: Performance and CPU (Meeting SDK)", a reference in the Zoom plugin for Claude in Anthropic's knowledge-work-plugins repository. The advice is conditional: developers of Zoom Meeting SDK web integrations should make sure it is configured when required. For details, the reference sends readers to a separate file, `sharedarraybuffer-gallery-view.md`.